Trying one idea for a faster Claude API application is a different job from choosing among a long list of them. For the long list, the candidates have to be weighed against one another, with an eval showing whether quality held. The claude-api skill's `latency-optimize` workflow, which works on time per completed task, supports this as a search over candidate changes. The agent finds the procedure in the skill's file `shared/latency-optimization/search.md`. "No changes recommended" counts as a valid finding in this workflow.